**Odd result today: `user_preferences` gave me an empty `data` array, yet `has_more` was `true`. Is that a bug, or am I finished?**

Neither. On the Compliance API's user preferences endpoint (`GET /v1/compliance/organizations/{org_uuid}/user_preferences`, beta, Claude Enterprise organizations only), a page may contain fewer records than `limit`, or zero records, while later pages still remain. The size of `data` tells you nothing about whether the listing has ended.

The stop signal is `next_page` being `null`, which coincides with `has_more` being `false`. Until you see that, send the `next_page` token back unchanged as the `page` query parameter and fetch again, keeping the same `include_unset` and `user_ids[]` values on each request.